WooCommerce Customer Support by Chatway, a plugin in the Claude marketplace, is described in its listing as identifying checkout issues, payment failures and lost sales opportunities. The listing also says that it drafts personalized replies to order, shipping and refund questions, prioritizes tickets, and generates reports for the user's WordPress developer. All of this runs on Chatway conversations, without direct access to live orders.